To see which Cowork sessions were started on claude.ai web or mobile, a Claude Enterprise organization sends a listing request to Anthropic's Compliance API. The feature, announced on August 3, 2026, is in beta. The request uses the GET method on this path:

```
GET /v1/compliance/apps/sessions/remote
```

What comes back is the list of web- and mobile-started Cowork sessions, which compliance teams can bring into their audit process.